Scope and app type alignment is a check in the OAuth 5-Minute Preflight Runbook of the partner-built Zoom plugin for Claude. It has three parts: verify that the required scopes have been added to the Zoom app, re-authorize after any change to scopes, and make sure the app type supports the behavior being requested.